Where should a desktop screenwriting program hide its secret key? Its author has no server, ships an installer to every customer, and has been considering obfuscating a credential inside the binary so writers can log in with their Claude accounts. No such credential is needed. For signing in with Claude (beta), a desktop, mobile, or CLI app with no back end is registered as a public client. The author selects that type under **Authentication mode** when creating the OAuth app in the Claude Console. A public client sends no credential, so the client authentication step is skipped entirely. Two limits are worth knowing. Only a confidential client can add Linked billing, and an app that runs only in a browser doesn't follow this route: it must add a back end and use a confidential client.